**Q: So to read interactions out of Zoom Quality Management, I list them with one call and then look at a specific one by its ID with another, correct?**

Correct. The Zoom Quality Management API has two read operations for interactions:

```
GET /qm/interactions
GET /qm/interactions/{interactionId}
```

`GET /qm/interactions` lists interactions, and its operation ID is `ListInteractions`. Adding the `{interactionId}` path parameter gives the operation that views one interaction's detail, whose operation ID is `InteractionDetail`. The Zoom plugin's quality-management.md reference, in Anthropic's knowledge-work-plugins repository, places both under the Interactions tag, and both paths are relative to the base URL `https://api.zoom.us/v2`.